**Approving a script is not approving all its MCP tool calls**

When a user approves a model-written script, the tool calls that script issues at runtime are not all approved along with it. If a Model Context Protocol (MCP) host asks a human to confirm a tool when the model calls it directly, the same policy should hold when the call comes from sandboxed code. The reason is that the broker relaying those calls counts as the MCP host under the specification. In programmatic tool calling, or code mode, this requirement is called per-call authorization.